`storage_not_approved` sends a platform to the user profile when troubleshooting a request under Enterprise Frontier Safeguards (EFS, beta) on Claude Models on Google Cloud (Google managed). A user profile represents one end customer, and its `uprof_` ID goes on every request made for them. On seeing this error, check that the request names a profile whose status is active. Timing can also explain it, because a new profile can take a minute or more to reach Google Cloud.